A solar-panel installer's developer tried the old fix of switching everything off and on again. Claude had stopped consulting the company's screening server after repeated failures, so she disabled the whole feature and re-enabled it. The tripped warning vanished, yet her server logs stay empty.

Her organization uses Inference hooks, the Claude Enterprise feature that holds prompts and tool calls for a verdict from an AI security server. The warning came from its circuit breaker, which stops enforcement after sustained failures of that server. Turning **Allow for your organization** back on, in **Data and privacy** settings, does two things: it clears a tripped circuit breaker, and it forces **Enforce verdicts** off.

With **Enforce verdicts** off, the server is never contacted and nothing is inspected, even if enforcement was on before. Once the server is ready, she turns **Enforce verdicts** on again on the Inference hooks settings page.